Some, but not all, of the pass-rate deficit for Claude Opus 5.5 with Claude Haiku 5.5 subagents and a delegation prompt came from scoring rules. In Anthropic's coding benchmark on Claude Managed Agents (October 2026), the deficit against Claude Opus 5.5 alone was 4.2 points, 3.6 (1.0 to 6.3) after part of a run was redone, and 1.7 (4.4 fewer to 1.1 more) with stopped and voided attempts removed from both sides. Safety stops, safeguard refusals and voids all scored as failures. Only subagent setups had voided attempts: 72 of 2,010 with the prompt, 57 in a single run.